A faulty migration wiped one column in a fleet-maintenance app's database: the access token saved when a trucking company agreed to pay for its own Claude usage. The developer worries that reconnecting will leave the company with a second link.

It won't, given how this company was connected. The app uses Linked billing, a beta Claude API feature in which an approval connects a customer's Claude organization to one of your user profiles, and it asked only for the `billing:attribution` scope. Send someone with the company's Admin or Billing role to approve `billing:attribution` once more. The code exchange hands back the existing connection ID along with a new access token. Save that token.

This outcome holds only for `billing:attribution` repeated alone. Repeating `billing:attribution offline_access` returns `invalid_grant`, and changing the scopes replaces the connection with one under a new ID.